Yuki heard that agent instructions should teach general methods, so she began stripping every concrete detail from hers. Out went the weekly report layout and the notes on using her charting tool. The reports lost their consistent shape.

She overcorrected. An Agent Skill, written in a `SKILL.md` file, should favor reusable procedures over one-off answers, but that preference leaves room for specifics. Output format templates, constraints like "never output PII," and tool-specific instructions are all valuable in Agent Skills. The requirement is that the approach generalizes even when individual details are specific. Yuki can restore the report template and the charting notes, since both apply to every weekly report. What she should leave out is an answer that fits only one particular week's question.